With interleaved thinking, a supported Claude model such as Claude Opus 5.6 can think again after each tool result. Without the feature, thinking happens a single time, at the start of Claude's turn. Take a turn that looks up a product record and then a supplier record: interleaved thinking allows reasoning after the product lookup and again after the supplier lookup, in addition to the opening reasoning.